Tools, then system prompt, then messages: that is the sequence in which the parts of a Claude request are cached. A developer working with Claude on Google Cloud's Vertex AI is not limited to one caching point per call. The tool schemas can be marked, and the system prompt can be marked as well in the same request. Each of these marks is a cache breakpoint, and prompt caching accepts several of them in a single request.